**Q: Skills, scheduled tasks, shared folder: what did each turn into when Shahboz Ibragimov migrated to Claude Managed Agents?**

A: Each piece of his Claude prototype had a counterpart, according to the October 2026 article by the Anthropic Japan sales rep:

- The skill, which held the instructions for one job, became the agent's system prompt.
- The scheduled task became a schedule on the agent's deployment.
- The shared folder that served as the knowledge base became a memory store.

He still asks for changes in plain language, though now in a single Slack channel. Every change to an agent's instructions is saved as a new version, which gives each agent a numbered history of its instructions.